**Nothing is technically broken, but customers keep struggling because a feature is missing. In the customer-escalation skill, that goes to product management rather than engineering, right?**

Yes. The customer-escalation skill in Anthropic's customer-support plugin routes a feature gap that causes customer pain through the L2 → Product path, which goes from senior support (L2) to product management. The same path covers cases where a design decision is needed, where a workflow doesn't match customer expectations, or where competing customer needs require prioritization. The escalation should present the customer use case, the business impact, the frequency of the request and, if known, competitive pressure.